Sixty schema-enforced tools in one request would exceed the cap of 20 on Claude 5.5 and earlier models, yet they fit on Claude Sonnet 5.6, whose cap is 256. Those tools aren't held to the limits on optional and union-type parameters on this model either. Each schema still has to respect the remaining JSON Schema limitations that govern structured outputs and strict tools, the tools defined with `strict: true`.